"Last check couldn't start" is a message on the risk detection page of a self-hosted Claude Managed Agents server. It means that the server's setup stopped the check. One example is having `inference.provider` set to `gateway`. The server log gives the reason, so look there. If an earlier check completed, the page shows **Failed** in place of this message, and that label's tooltip says that the server's setup stopped the check.